**One of our analysts is off the approved network. Can she still use connectors, or the Office add-ins, under our Claude Enterprise IP allowlist?**

Not within your organization. Outside the allowlist (a beta feature), she loses access to the organization in Claude in a browser, the desktop apps, the mobile apps, Claude in Chrome, the Office add-ins, Cowork, and Remote Tools. Claude Code is blocked too when she signs in with her Claude account.

Connectors and artifacts in those apps are part of the block, with one exception: artifacts that a user shared outside the organization. Three products aren't covered by the allowlist at all, namely Claude Design, Claude in Slack, and Claude Academy.